Summing a connector's two credential-type user counts does not reliably give its number of users in the Claude API's beta Get Connector Usage endpoint (`GET /v1/organizations/analytics/connectors`; Claude Enterprise plan, `read:analytics` scope). A user who made requests with no stored credential falls outside both counts, while a user who used an organization-managed credential and also an individual one on the same day lands in each. The two independent fields are `managed_auth_distinct_user_count`, for Enterprise Managed Auth credentials, and `individual_auth_distinct_user_count`, for credentials that users connected themselves.